Priyanka is the only designer at a startup selling hiking gear. Over the next year she expects to work on a public site, an online shop, phone apps for both major platforms and possibly a desktop program. Before adopting a design plugin for Claude, she wants to check that it is not limited to web pages.

The marketplace listing for Human Design answers this in one line: "Sites, web apps, desktop, iOS, Android and stores." By the listing's account, her public site, shop, two phone apps and desktop program all fall within its stated range, and web apps do as well. Human Design is described there as a plugin for interfaces that look made by a person for the product rather than generated. Priyanka can add it through the "Add to Claude" link at claude.com/marketplace/plugins/human-design.